Olu maintains a dashboard for a Claude Enterprise construction firm. One panel shows only the rules that particular staff groups have for a company add-on, so his code downloads every rule and discards the company-wide one afterward.

The Plugins API can do that filtering for him. List Plugin Installation Settings has an optional `target_type` query parameter that limits results to a single kind of target. The value `organization` returns the organization-wide setting, and `rbac_group` returns the settings that belong to RBAC Groups. For the group panel:

```bash
curl "https://api.anthropic.com/v1/organizations/plugins/$PLUGIN_ID/installation_settings?target_type=rbac_group" \
    -H 'anthropic-version: 2026-10-21' \
    -H "Authorization: Bearer $ANTHROPIC_API_KEY"
```

If Olu later queries with `target_type=organization`, he should allow for finding no entry, because that setting is absent while the Plugin inherits its marketplace's default.